**A setting that stops 0.18.0 from starting on your database**

Returning to release 0.18.0 or earlier of self-hosted Claude Managed Agents depends on that release being able to start against your database. One optional change on 0.20.0 removes that ability as soon as servers have run with it. Postpone it until your decision to stay on 0.20.0 is firm. The change is bucket storage for skills, configured through `skills.store`.